A six-part path takes a scientist from planning to measurement. It opens with "Lay the groundwork," continues through "Give AI the context and goals it needs" and "Build good habits for working with AI," and moves on to "Learn to work agentically." It closes with "Find the edge of Claude's evolving capabilities" and "Set benchmarks for the progress that matters to you." This sequence forms AI Fluency for Scientists, a beta course on Claude Academy.